Gareth, a teaching assistant in biology, got a polished diagram of cell division from Claude and was ready to paste it into tomorrow's slides as though it came from the course textbook.

He should check it first. An inline visual, which Claude draws within a chat answer, is built for the user's question and is not pulled from a verified source. It can therefore be wrong in ways that a textbook figure usually is not. Gareth should look at it with some skepticism and compare its content against a real source before treating it as authoritative. If something is off, he can say so and Claude redraws it.

The check also shows what he knows: spotting an error means he understands enough to notice one, while being unsure marks a shaky area. Inline visuals are in beta on all plans, on web and desktop, not yet mobile.